Tomás wrote a nightly code-review bot that forgets everything between runs. His workaround was a small SQLite table of past findings that he pastes back into each prompt, and he is tired of maintaining it.

Resumed sessions in the Claude Agent SDK remove that table. In the Claude Cookbook scheduled repository reviewer, written in Python, each run continues the previous run's session by setting `ClaudeAgentOptions(resume=...)`. The resumed session brings the entire earlier pass along, both the findings and everything the reviewer read, so the agent begins with that material loaded instead of starting empty. Tomás has no separate store to build.

He should still treat resuming as a design decision. It suits a reviewer that has to remember its last pass, while other scheduled jobs are better served by starting a fresh session each time.